**Could someone show me a complete, real tool schema for Claude in Python? I learn better from a full example than from a field list.**

Here is one for a function called `get_current_datetime`:

```python
get_current_datetime_schema = {
    "name": "get_current_datetime",
    "description": "Returns the current date and time formatted according to the specified format",
    "input_schema": {
        "type": "object",
        "properties": {
            "date_format": {
                "type": "string",
                "description": "A string specifying the format of the returned datetime. Uses Python's strftime format codes.",
                "default": "%Y-%m-%d %H:%M:%S"
            }
        },
        "required": []
    }
}
```

All three main parts of a Claude tool specification are present. `name` gives the function name, `description` says what the tool does, and `input_schema` describes the single argument, `date_format`, in JSON Schema format. The one-sentence description here is brief; for your own tools, aim for 3-4 sentences that also say when to use the tool and what it returns.